**Redirecting Claude Code mid-task**

When Claude Code is partway through a task and heading somewhere unwanted, the developer can interrupt it and keep the same conversation going. Only the generation in progress is cancelled, and the next message can simply give new directions, so restarting from scratch is unnecessary. The keyboard shortcut for this interruption is Ctrl+C.